**Dollar amounts in the Spend limit bar**

*I thought `/usage` only showed a percentage for Claude apps gateway caps. A coworker says hers shows dollars. Which is it?*

It depends on versions. With Claude Code v2.1.284 or later on the developer's machine and v2.1.284 or later on the gateway server, the **Spend limit** bar in `/usage` shows estimated spend and the cap in US dollars:

```text
$271.40 / $500.00 spent this month
```

The status line script's input receives the same amounts plus the cap's period. If you see only a percentage, check both versions. There is one other cause: before v2.1.295, Claude Code skipped fetching the dollar amounts when `CLAUDE_CODE_DISABLE_NONESSENTIAL_TRAFFIC` was set. The spend figure is the gateway's own estimate.